# Keys and status labels in the Claude Code terminal

Two consecutive days of Claude Code releases in August 2026 changed how several keys behave at the prompt.

Version 2.1.238 (August 20, 2026) introduced the `keybindingFlavor` setting. Its default value, `"classic"`, left existing behavior unchanged. The value `"readline"` made Ctrl+W delete back to the previous whitespace, as it does in Bash:

```json
{
  "keybindingFlavor": "readline"
}
```

Version 2.1.239 (August 21, 2026) extended the `"readline"` flavor so that word keys matched Bash as well:

| Key or rule | Behavior under `"readline"` | Release |
|---|---|---|
| Ctrl+W | Deletes back to the previous whitespace | 2.1.238 |
| Alt+F, Ctrl/Option+→ | Stops at the end of the word | 2.1.239 |
| Alt+D | Deletes to the end of the word | 2.1.239 |
| Ctrl+Y | Pastes back what Alt+D deleted | 2.1.239 |
| Punctuation | Separates words | 2.1.239 |

Fullscreen mode lost a shortcut in 2.1.238. Ctrl+L and Cmd+K were changed to always just repaint, and the double-press shortcut for `/clear` was removed. Someone used to pressing the key twice has to run `/clear` instead.

The same release changed a label in command-line output about MCP (Model Context Protocol) servers. When a server is disabled, `claude mcp list` and `claude mcp get` were changed to print `⊘ Disabled` for it. They no longer opened a connection to a disabled server to check its health.